**`client.UserProfiles.Get`, `Update` and `Delete` in the Anthropic Go SDK**

`client.UserProfiles.Get`, `client.UserProfiles.Update` and `client.UserProfiles.Delete` each address one user profile at /v1/user_profiles/{user_profile_id}. In the Anthropic Go SDK (anthropic-sdk-go), `Get` reads the profile with GET, `Update` changes it with POST, and `Delete` removes it with DELETE. All three take a context, the `userProfileID` string and their own params type. `Get` and `Update` return `*anthropic.UserProfile`, while `Delete` returns `*anthropic.DeletedUserProfile`.

```go
// query:  anthropic.UserProfileGetParams
// params: anthropic.UserProfileUpdateParams
// body:   anthropic.UserProfileDeleteParams
profile, err := client.UserProfiles.Get(ctx, userProfileID, query)
updated, err := client.UserProfiles.Update(ctx, userProfileID, params)
deleted, err := client.UserProfiles.Delete(ctx, userProfileID, body)
```